# How to research a destination airfield with the Airfield Directory plugin

These steps follow the capabilities that the Airfield Directory plugin's Claude marketplace listing describes, in the order a general aviation pilot might use them before a flight.

**1. Find the field.** Ask Claude to search for the destination. The plugin accepts an ICAO code (the airfield's international identifier), a name or a city, and its listing puts worldwide coverage at over 40,000 airfields. When the goal is to see what lies in an area, use a geo search.

**2. Check the weather.** Request live METAR and TAF data. A METAR reports observed conditions at an airfield and a TAF forecasts them. Airfield Directory adds crosswind analysis for individual runways and decodes hazards.

**3. Look at the field.** The plugin can show live airfield webcams, which gives a view to set beside the coded weather.

**4. Price the visit.** Landing fees and fuel prices can be compared, and this data comes from Aerops.

**5. Read what other pilots say.** Community pilot reports carry insider tips about transport, facilities and local quirks.

**6. Fit it into a route.** For a trip that crosses regions, narrow the candidate stops by four filters: IFR capability (support for flight under instrument flight rules), fuel type, runway length and community ratings.